A student writing a flashcard generator with a Claude SDK has been pasting his secret directly into the top of each script, then deleting it before sharing the code with classmates. He also wants to try the CLI and dreads pasting it in yet another place.

Neither tool needs the pasting. The Claude SDK and the CLI automatically read a Developer API key, the secret that lets code call the Claude API, from the `ANTHROPIC_API_KEY` environment variable. He sets it in his terminal:

```bash
export ANTHROPIC_API_KEY="sk-ant-..."
```

The `sk-ant-...` placeholder stands for the full key that he copied from the Claude Console. This command covers the current shell session only. Setting the variable for every new shell, or on Windows, is explained under "API key" on the CLI authentication options page.